`active-share-change` is the client event that drives receiving a screen share in the Zoom Video SDK for Web. In the partner-built Zoom plugin's guide, its handler checks `payload.state`. If the state is `'Active'`, it calls `startShareView` on the media stream with a canvas and `payload.userId`; for any other state it calls `stopShareView`.

```javascript
// Receive share (event-driven)
client.on('active-share-change', async (payload) => {
  if (payload.state === 'Active') {
    await stream.startShareView(canvas, payload.userId);
  } else {
    await stream.stopShareView();
  }
});
```